In Claude Managed Agents, the environment config owns the description of the sandbox, the place where an agent's tools execute. The agent config has no part in that description: its contents are tools, skills, model and system prompt. Since the sandbox is defined outside any single agent, one environment config is reusable across agents, even when those agents have different system prompts or different skills.